**Why some emails have `NULL` for `imap_uid`**

A `NULL` in the `imap_uid` column is expected for any email that the email-agent demo stored before that column existed. A populated UID, the IMAP server's identifier for the message, appears on new emails synced afterward. The dividing line is the moment when `add-imap-uid.sql` is run, the migration in the anthropics/claude-agent-sdk-demos repository that adds the column to the demo's `emails` table.